How does an MCP server announce that its authorization server is reachable on the tunnel hostname? In a Claude Platform MCP tunnel (research preview) that carries backend OAuth calls, it lists `https://auth.<tunnel-domain>` in an `authorization_servers` array and gives `https://mcp.<tunnel-domain>` as its `resource` value. Both values belong in the JSON document that the MCP server returns from `/.well-known/oauth-protected-resource`, which is separate from the discovery metadata served by the authorization server.